**Decision Guide: Narrowing a Wyndham Search in Claude**

The Wyndham Hotels and Resorts plugin in the Claude marketplace lets travelers explore, according to its listing, thousands of hotels in more than 95 countries. Four questions help shrink that field.

**What is the trip for?** The listing names family vacations, business stays and road trips among the trips the plugin helps plan.

**Which brand tier fits?** Wyndham's brands are grouped into three tiers in the listing, each shown with examples:

| Tier | Example brands |
|---|---|
| Economy | Super 8, Days Inn, Microtel, Travelodge |
| Midscale | La Quinta, Baymont, Ramada, Wingate |
| Upscale | Wyndham, Wyndham Grand, Dolce, Registry Collection Hotels |

**What kind of stay is needed?** With the plugin, a traveler can set amenities and prices side by side across the Wyndham Hotels & Resorts portfolio. The types of stay that the listing names are affordable hotels, airport stays, beach resorts, extended-stay options, pet-friendly rooms and business accommodations. A traveler bringing a dog can ask about pet-friendly rooms, and one staying a long time can ask about extended-stay options.

**Are there points to spend?** Anyone holding Wyndham Rewards points can use the plugin to explore how to use and maximize them. The points go toward free and discounted nights around the world.